Why would a city-council digest stay silent while its summaries are being written? The tool uses a main agent that hands each agenda item to a subagent. Its developer confirmed that the stream URL asks for incremental text, yet none shows up during the summarizing.

In Claude Managed Agents (beta), incremental text comes from live previews: `event_start` and `event_delta` events sent to a connection that passed `event_deltas[]`. When the opt-in is present and those events are absent, the turn ran on a thread other than the one the connection reads. The session-level stream previews only the primary thread, and a child thread's previews are never cross-posted to it. List the threads to find which one ran, then open its stream with the same parameter and the managed-agents beta header:

```
GET /v1/sessions/{sid}/threads
GET /v1/sessions/{sid}/threads/{tid}/stream?event_deltas%5B%5D=agent.message
```